Forty members of a community makerspace can edit the `CLAUDE.md` in the repository behind their laser-cutter queue. The developer of the space's assistant, built on the Claude API, was about to paste that file and some stored memory into the system prompt.

The question to ask first is whether the user would expect Claude to trust the file. When other people can edit it and the answer is no, its text is a route for indirect prompt injection, meaning instructions planted in content that Claude reads. Such text goes to Claude only inside a `tool_result` block, and that includes the very first version loaded.

It never belongs in a `role: "system"` message or in the text of a user message, and in new conversations it stays out of the top-level `system` field. The same test applies to an `AGENTS.md` and to stored memory.